A developer notices something odd in his Claude Code cloud session: `gh api` calls to his repository succeed, yet his own script, which reads `GITHUB_TOKEN`, ends up holding a value that isn't a token.

This happens when neither `GH_TOKEN` nor `GITHUB_TOKEN` is set and the GitHub proxy is handling authentication for the session. In the commands Claude runs, both variables then read as the placeholder string `proxy-injected`, and the proxy substitutes the real credentials on outbound GitHub requests. That is why `gh api` works for attached repositories with no token of his own, while a script reading the variable directly gets the placeholder and not a usable token.

To check which case applies, he asks Claude to run:

```bash
echo $GH_TOKEN
```

Cloud sessions are available on Pro, Max, Ultra, and Team plans, and on Enterprise seats that include Claude Code.